Five-minute prompt cache entries get two special rules when the Claude API bills a request that mixes 1-hour and 5-minute lifetimes. First, a hit on such an entry does not count toward position `A`, the token count at the last cache hit, if a 1-hour `cache_control` block after it is a cache miss. Second, a request that reads such an entry restarts its 5-minute lifetime, even when that request now sets `"ttl": "1h"`.